Questions about clinical trials come in several shapes, and Claude has a tool for six of them. Finding studies broadly calls for `search_trials`, while reading one protocol in depth calls for `get_trial_details`. A company's pipeline is the job of `search_by_sponsor`, and locating researchers or sites belongs to `search_investigators`. Outcome measures are compared with `analyze_endpoints`, and trials are matched to patient criteria with `search_by_eligibility`. These six are the primary tools that come with the ClinicalTrials.gov connector for Claude.